**Splitting Claude Code usage by how sessions were launched**

A cloud session started from the mobile app is labeled `remote_mobile` in Claude Code's OpenTelemetry data, one started from Claude Desktop is labeled `remote_desktop`, and `remote` is another cloud value. A Claude Desktop Code tab session outside the cloud shows `claude-desktop`, or `claude-desktop-3p` on a third-party deployment. A Claude Tag session shows `claude-in-slack`. Other labels include `cli`, `sdk-cli`, `sdk-ts`, `sdk-py` and `claude-vscode`. All of these are values of `app.entrypoint`, which is exported only after you set `OTEL_METRICS_INCLUDE_ENTRYPOINT=true`, since that variable defaults to false.